The food pantry near a dental hygienist's office has put out an appeal, and she wants to respond tonight. Her charitable money sits in Daffy, a donor-advised fund that holds a person's giving in one account, and she cannot remember how much of it is available.

With the Daffy MCP plugin added to Claude, she can ask directly. Its Claude marketplace listing, under the heading "Know where you stand," names four things a user can ask for: the fund balance, how much they can give right now, how the fund is invested, and how it has performed. The hygienist might type, "What's my Daffy balance, and how much can I give right now?" She could follow with a question about how the fund is invested, since Daffy members can invest what they contribute.